**What the Google Cloud operator must be able to do for Claude CMEK**

Creating key rings, creating keys, and setting IAM policy on them are the abilities required of whoever handles the Google Cloud part of customer-managed encryption key (CMEK) setup for Claude. These match the setup steps, in which the key is made and Anthropic's service account is granted access to it. The Cloud KMS API must also be on. The role covering those abilities is `roles/cloudkms.admin`, and an equivalent is accepted too.